Something has gone wrong at a home-cleaning company: a customer says she booked a visit and never heard back. The operations manager, Imani, does not yet know whether to look at the messages, the appointments or somewhere else in GoHighLevel.

A question like this can span more than one area, and the MakeBox for GoHighLevel plugin in the Claude marketplace includes makebox-crm-operator, which draws on the plugin's relevant skills. It investigates or operates an authorized GoHighLevel location, using MakeBox MCP, the plugin's connection to the GoHighLevel CRM, and the relevant bundled skills. Those bundled skills include makebox-ghl-calendar-sales, which reviews calendars, appointments, sales opportunities and pipelines. Imani's case is the investigating side of makebox-crm-operator. Its description also covers operating a location, and in either case the location is an authorized one.